To pull the message history and file metadata belonging to a single chat, a caller of the Claude Compliance API needs that chat's `claude_chat_id`. The identifier replaces the placeholder in the path shown below, and the call is sent as a GET. The API reference lists this operation under the title "Get chat messages".

```
GET /v1/compliance/apps/chats/{claude_chat_id}/messages
```